**Q: Border rules in the 3-statement-model skill of anthropics/financial-services?**

There are four, given as visual separation guidelines in the skill's formatting reference (`references/formatting.md`, in the model-builder agent plugin of Anthropic's GitHub repository anthropics/financial-services).

1. A thin vertical border separates the historical columns from the projected columns.
2. A thick bottom border follows section totals, with Total Assets as the example given.
3. A single bottom border marks subtotals.
4. A double bottom border marks grand totals.

Only the first of the four is vertical. The other three are bottom borders, and their style tells a reader whether a row is a section total, a subtotal or a grand total.